**Why a user may be unable to sign in to Microsoft 365 from Claude**

An individual user cannot authenticate with their account until an administrator has turned on the integration for the whole organization. Anthropic stated this requirement on October 16, 2025, when it said that every customer on the Claude Team plan or the Claude Enterprise plan could get the integration that day. The rule and the availability both apply to the Microsoft 365 connector for Claude.